The ideal car insurance chat in Anthropic's customer support agent guide follows a customer from hello to goodbye. Claude greets the customer warmly, provides information on electric vehicle coverage, and adds source links when answering questions about unique electric vehicle insurance needs. It redirects questions unrelated to insurance or cars and obtains a quote through the quote generation API tool. Finally, Claude answers follow-up questions, guides the customer to the next steps in the insurance process and closes the conversation.